**What the MCP Infrastructure Working Group sets out to produce**

The Model Context Protocol (MCP) project has an Infrastructure Working Group, which builds and maintains the project's shared infrastructure and automation. The initial draft of its charter was recorded on 2026-09-22, with David Soria Parra, Sambhav Kothari, and Den Delimarsky as Leads.

The charter names three kinds of deliverable: working infrastructure, automation repositories, and documentation for using and maintaining them. The documentation is therefore a deliverable in its own right, and it serves both the people who use a tool and the people who keep it running.

The group is not meant to start from nothing. Its initial work should build on the `modelcontextprotocol/access` repository on GitHub and on the existing service repositories. This matches a wider principle in the charter, that infrastructure which works well should stay in place.

The first priorities were taken from the group's founding discussion. There are five of them:

1. Access and account provisioning
2. Organization invitations
3. Planning and voting tools
4. Meetings
5. Discord notifications and MCP bridges

Progress on this work is to be followed on a shared GitHub Project board, which will track tasks, owners, and dates. The charter says that the board will be linked once it is created. Individual tasks are tracked as GitHub issues in the relevant repositories, and contributors can take them on according to their availability.